Two products share one engineering team at a podcast company: a chat helper built on the Messages API and a show-notes generator built on Claude Managed Agents. The chat helper already displays a live line describing what Claude is reasoning about, and the product manager asks for the same line in the generator.

That line comes from thinking titles, a beta feature that only the Messages API supports. There, a streamed request sets `thinking.display` to `"titles"` and sends the `thinking-display-titles-2026-12-01` header. Managed Agents can't do this, because an agent has no `thinking` field and therefore no display setting in which `"titles"` could go. For the show-notes generator, the team follows the agent's progress through session events instead.